**Annotated code: one attributed call to Claude in Amazon Bedrock, line by line**

This Python snippet sends a message to Claude Opus 5.5 through `bedrock-mantle` (Claude in Amazon Bedrock) and attributes it to an end customer by way of a user profile ID.

```python
from anthropic import AnthropicBedrockMantle

client = AnthropicBedrockMantle(aws_region="us-east-1")

message = client.messages.create(
    model="anthropic.claude-opus-5-5",
    max_tokens=1024,
    messages=[{"role": "user", "content": "Hello, Claude"}],
    user_profile_id="uprof_011CZkZCu8hGbp5mYRQgUmz9",
)

print(message)
```

**The client class.** `AnthropicBedrockMantle` matters here. The SDK client for the Claude API would send the ID in the `anthropic-user-profile-id` header, which Amazon Bedrock doesn't read. The request would go unattributed, and you can't count on an error to tell you. Keep that client away from Bedrock traffic.

**The `model` argument.** Every model on Amazon Bedrock accepts a user profile ID, with one exception: Claude Opus 4.1. If you switch this call to that model, delete the `user_profile_id` line, since including it can produce a `400`. The resulting request isn't attributed to anyone.

**The `user_profile_id` argument.** The latest version of this client turns the argument into a top-level `user_profile_id` field in the request body, so no extra code is required.

**Without this client.** When you build the request body yourself, placement depends on the operation. An `InvokeModel` body takes `user_profile_id` at its top level. A `Converse` body takes it one level down, inside the `additionalModelRequestFields` object.